**Matching existing materials to a Cowork starting option**

The location of a user's materials determines how best to begin a project, the workspace for a stream of work in Claude Cowork. Someone who already works out of a folder on their computer can point the project at it and get it as the working directory. Someone who has developed a project through conversations with Claude can start from that one to bring over its knowledge and instructions. With nothing in place yet, the remaining option is to start from scratch, empty, filling in context and instructions over time.